**Q: We're starting a project on the Claude API and I assumed we should go straight to Claude Fable 5.2. Is that the sensible default?**

For most workloads, no: begin with Claude Opus 5.6. It is built for long-running agentic coding and knowledge work and is the recommended starting point when you're unsure which model to use.

Two situations point to Claude Fable 5.2 instead. One is that the job involves demanding reasoning or long-horizon agentic work, which is what Fable 5.2 is designed for. The other is that you have run your evals on Claude Opus 5.6 at a higher effort level (the effort parameter steers how much the model thinks) and the results still fall short. So if Opus 5.6 underperforms at first, raise effort and re-run your evals before switching.